A contractor's site reliability engineer copies a working gateway configuration into a US Gov environment, and every request from the Claude Office add-in is rejected. The token validator is still pinned to `login.microsoftonline.com`. The claude-for-msft-365-install plugin warns that in US Gov sovereign deployments a validator pinned to `.com` rejects every request, because the token's issuer (`iss`) and signing keys (JWKS) use the `.us` host:

```
https://login.microsoftonline.us/<tenant-id>/v2.0
https://login.microsoftonline.us/<tenant-id>/discovery/v2.0/keys
```

The same applies to any AWS OIDC identity provider in the chain, so he checks that too. The admin consent URL for the customer's own Entra app also uses the sovereign authority:

```
https://login.microsoftonline.us/<tenant-id>/adminconsent?client_id=<app-id>
```

He updates the validator's expected issuer and key location to the two `.us` addresses.